**Q: I maintain an MCP extension that's heading for Beta. Will every later change need its own SEP and Core Maintainer review?**

No, only the entry does. Under SEP-3392 (Extension Lifecycle, created 2026-09-25), getting into Beta requires an Extensions Track SEP, the formal proposal type for Model Context Protocol extensions. The reason is that Beta is the earliest stage at which the project's name stands behind an extension, so it receives the full review that SEP-2133 already required for official extensions.

Once the extension is in Beta, changes need Extension Maintainer approval only, and they may be breaking. Sending each change to the Core Maintainers would hold extensions up behind a process that already takes months. You will need another SEP when the extension moves on to Stable or into the core specification.